**I see two `anthropic.messages.create` spans for a single user question, and the second has more input tokens. Am I sending a duplicate request?**

Those are two distinct steps of the Claude Python SDK tool runner, the helper that loops between Claude and your tools. Check `anthropic.message.stop_reason` on each OpenTelemetry span. The request where Claude asks for a tool ends with `tool_use`, and in content mode (which records messages) its `gen_ai.output.messages` holds a `tool_call` part with the arguments Claude chose. The final request ends with `end_turn`.

The later request also carries the tool call and its result, so `gen_ai.usage.input_tokens` grows. In a sample weather lookup on `claude-sonnet-5-5`, it rose from 397 to 484, which is the visible cost of the round trip. These attributes are in beta.